**Design note: what happened to existing configuration when Claude for Government settings changed**

When a rule for a setting changes, something has to happen to configuration already in place. Claude for Government handled this in three different ways across releases 2026.08.26.1 and 2026.09.02.1.

**Checked at the next change.** Release 2026.09.02.1 tightened two settings under Config > Compliance and telemetry, both marked as breaking changes. "Telemetry endpoint" began refusing addresses that products can't use, for example one with a password or a `?` query:

```
https://collector.example.com/ingest?team=ops
```

"Telemetry resource attributes" began refusing values over 255 bytes, with a space or an accented letter counting as three or more bytes. A 200-character value with 30 spaces shows the effect: the spaces cost at least 90 bytes and the other 170 characters at least 170, which makes 260 or more. For both settings, what was already saved is checked only when an admin next changes the setting, so a refusal can surface at a later edit.

**Applied after being ignored.** Release 2026.08.26.1 let a tenant admin raise "Session idle timeout" as high as 96 hours (5,760 minutes) and kept the default at 24 hours. A tenant value above 24 hours that had been saved earlier was ignored until that release. It then began to apply, up to 96 hours.

**Limited by app version.** The third breaking change in 2026.09.02.1 restricted "Advanced file analysis in Chat", under Config > Product availability, to Claude Desktop 1.14271.0 or later. On 1.13576.0, the one earlier version that had the feature, it stays off until the app is updated.